# Recipe: a rectangle-measuring tool that Claude can call from Ruby

A tool is application code that Claude can ask to have run. In the Anthropic Ruby SDK it takes two classes, one for the input and one for the behavior, plus the tool runner, a helper that manages the tool execution loop.

```ruby
anthropic = Anthropic::Client.new

class RectangleInput < Anthropic::BaseModel
  required :width, Float
  required :height, Float
  required :measure, Anthropic::InputSchema::EnumOf[:area, :perimeter]
end

class Rectangle < Anthropic::BaseTool
  input_schema RectangleInput

  def call(shape)
    case shape.measure
    when :area then shape.width * shape.height
    when :perimeter then 2 * (shape.width + shape.height)
    else raise ArgumentError, "Unsupported measure: #{shape.measure}"
    end
  end
end

anthropic.beta.messages.tool_runner(
  model: :"claude-opus-5-6",
  max_tokens: 1024,
  messages: [{role: :user, content: "What is the area of a 12.5 by 4 rectangle?"}],
  tools: [Rectangle.new]
).each_message { |message| puts message.content }
```

**Input class.** `RectangleInput` descends from `Anthropic::BaseModel`, and each `required` line names a field and its type. `EnumOf` confines `measure` to the two listed values.

**Tool class.** `Rectangle` descends from `Anthropic::BaseTool`. The `input_schema` line ties it to the input class, and `call` reads typed fields such as `shape.width`.

**Runner.** `tool_runner` sits in the `beta` namespace. It receives an instance (`Rectangle.new`) in `tools:`, and `each_message` walks through the messages that the loop produces.

**Substitutions.** The model is written here as a symbol; a constant such as `Anthropic::Model::CLAUDE_OPUS_5_6` is accepted too. The role `:user` could equally be the string `"user"`.

**Before running.** Since the client gets no arguments, its key comes from `ENV["ANTHROPIC_API_KEY"]`. An organization-scoped personal or service account key also requires the workspace ID in the `anthropic-workspace-id` request header.